**Design note: keeping one review-on workspace alongside review-off workspaces**

**Context.** On Claude Platform, Anthropic Human Review lets a specialized Anthropic team review what automated safety monitoring finds. An organization can enforce review settings across its new workspaces with a workspace policy, set on the Data retention page at platform.claude.com/data-controls/retention. Before choosing "off" as the standard, it should find the workloads that depend on "on".

**What breaks with review off.** App Attest doesn't work. Claude Managed Agents dreams stop, and both new and existing Claude Managed Agents sessions can stop. For an organization with a Legacy Zero Data Retention (ZDR) arrangement, the Batch API can't be used.

**Proposal.** Plan for a workspace that keeps review on, and route the affected work there.

- *Batches in a Legacy ZDR organization.* Moving a workspace to Enterprise Frontier Safeguards (customer-owned storage and customer-run review) leaves the restriction in place. Batches can be sent from the review-on workspace. The other option is to call the Messages API.
- *Agent sessions and dreams.* The limits on Claude Managed Agents apply to review-off workspaces, and a review-on workspace avoids them.
- *App Attest.* Keep it out of any workspace where review is off.

**Detecting misrouted work.** When a review-off workspace can't run sessions, creating one or messaging one usually returns status 400 with the code `workspace_human_review_disabled`. Alerting on that code catches the usual case but not every case, because some workspaces accept the request and the session then fails when it runs. Alert on run failures as well.